A senior developer on an accounting product remembers a past tracking plan that lived in a forgotten spreadsheet and drifted away from the code. This time she wants the plan kept where the code is kept, with a history of its changes.

The Product Tracking Skills plugin, listed in the Claude plugin marketplace, stores all of its artifacts in one directory:

```
.telemetry/
```

The listing gives the purpose of this location as version control alongside the code. She can therefore commit the contents of .telemetry/ to the same repository as the application. When a teammate asks where the output of a skill such as /product-tracking-design-tracking-plan went, she points to the .telemetry/ directory.